**Q: We're free to choose any language for a new MCP project and would like one from the first tier. Which SDKs qualify?**

Seven of the ten official Model Context Protocol (MCP) SDKs are Tier 1 in the 2026-07-28 MCP documentation: TypeScript, Python, C#, Go, Rust, Ruby and Swift. Tiers classify the official SDKs by feature completeness, protocol support, and maintenance commitment. The three languages outside Tier 1 are Java, which is Tier 2, and PHP and Kotlin, which are Tier 3. Once you have a candidate, read its documentation to see which protocol revisions it supports, because each SDK adopts new revisions on its own schedule.